**Q: All I want is one request in and JSON out, with no tools involved. Do I have to use the Claude Agent SDK for that?**

No. For single-turn requests without tool use, you can use structured outputs directly with the Claude API, a feature called API Structured Outputs.

Structured outputs in the Claude Agent SDK fit a different job: the agent works through multiple turns, uses whatever tools it needs, and then returns JSON validated against your schema in the `structured_output` field of the result message. Those tools can include custom tools that you give the agent to call during execution, before it returns the structured answer. Choose the Agent SDK for work like searching a codebase and running git commands first, and the Claude API for your single request.